To work on an email campaign through Claude, a user can draw on eight tools. A campaign is made with `create_campaign` and changed with `update_campaign`; `schedule_campaign` and `cancel_campaign` handle scheduling and cancellation, and `delete_campaign` removes one. Retrieval is covered by `get_campaign`, `list_campaigns` and `get_campaign_subscribers`. These campaign tools come with the MailerLite plugin, an email marketing listing in the Claude marketplace.